The MongoDB Atlas plugin for Claude lists six tools whose names refer to clusters:

```
atlas-create-cluster
atlas-create-free-cluster
atlas-inspect-cluster
atlas-list-clusters
atlas-pause-resume-cluster
atlas-upgrade-cluster
```

All six appear in the plugin's tool list in the Claude marketplace. Two of them are create tools, one of which names a free cluster. The plugin's key features include creating and upgrading clusters and inspecting cluster metadata across a user's projects and organizations.